**Running a one-off query without a transcript on disk**

For a TypeScript Agent SDK call that will never be resumed, Claude Code can skip writing the session transcript to disk. The cost is the ability to resume, which is lost for that session. Expect some session files to be saved to disk regardless. This behavior is off unless requested, because the controlling boolean is `true` by default; request it by passing `false` for `persistSession`.

```typescript
import { query } from "@anthropic-ai/claude-agent-sdk";

for await (const message of query({
  prompt: "Hello",
  options: { persistSession: false },
})) {
  console.log(message);
}
```